`end_running_calls()`, the cleanup step in Anthropic's Python async tool loop tutorial for the Claude Messages API, makes no API request. It only writes results into `messages`, the conversation history: final results that went unsent, plus `failed` results for background calls that it stops. The tutorial program exits afterward and discards that list. The added results count only in an application that saves `messages` and sends the conversation again. Such an application should save right after the cleanup has ended the calls, including when the loop itself failed.